**Q: We run an agent portal for Zoom Cobrowse. Where should we stop an unauthorized staff member from getting into a session?**

Do it before the token is generated. The partner-built Zoom plugin's customer support co-browsing guide (`anthropics/knowledge-work-plugins`) recommends verifying agent credentials ahead of token generation and shows this check:

```javascript
async function validateAgent(agentId) {
  const agent = await database.agents.findOne({ id: agentId });
  
  if (!agent || !agent.cobrowseEnabled) {
    throw new Error("Agent not authorized for cobrowse");
  }
  
  return agent;
}
```

The function looks the agent up in your database by ID. It throws "Agent not authorized for cobrowse" in two cases: when no such agent exists, or when the record lacks the `cobrowseEnabled` flag. Otherwise it returns the agent record.